**Q: The Anthropic Terraform provider is Apache 2.0, right?**

Yes, with one exception to keep in mind. The project, which lives in the GitHub repository anthropics/terraform-provider-anthropic, is licensed under the Apache License, Version 2.0, and the repository's `LICENSE` file is the place to read it. The exception covers any file whose header names another license. The repository's `NOTICE` file lists those files. If you need to know which terms apply to a particular file, read its header and check `NOTICE`; a file whose header names no other license falls under Apache 2.0.